Full web pages delivered as clean Markdown, with JavaScript-rendered pages included, are among the things Claude can get from a plugin made by Oxylabs. The same plugin also provides company profiles and search results for any country. In the Claude marketplace it is listed under the name Oxylabs Web API.